**The `slack_parent_channel` level in `items.sources`**

`slack_parent_channel` is a settings level found under `items.sources.instructions`, `items.sources.model` and `items.sources.reply_mode`, objects that record which level a channel's setting comes from. They belong to the `anthropic_beta_claude_tag_slack_channels` data source in the Anthropic Terraform provider, a public beta. The level has one read-only string, `slack_channel_id`, holding the parent channel's identifier, which starts with `slch_`.

```text
items.sources.instructions.slack_parent_channel.slack_channel_id
items.sources.model.slack_parent_channel.slack_channel_id
items.sources.reply_mode.slack_parent_channel.slack_channel_id
```